Step 5 of the international-expansion skill, in the employment-legal plugin of Anthropic's claude-for-legal repository, is titled "Create the expansion tracker". It tells Claude to write a new YAML file at this path, where the country slug is the lowercase, hyphenated country name:

```
~/.claude/plugins/config/claude-for-legal/employment-legal/expansion-[country-slug].yaml
```

The file holds all the open items identified in Steps 2-4 of the workflow, and it persists across sessions.